**Q: How can Claude for Manufacturing tell when "actual" hours are really just the ERP posting the standard time?**

The `data-consolidate` skill has a backflush check for this, run in code on every actuals row (the hours booked against an operation of a production work order). It sets this flag:

```
actuals_confidence: probable_standard
```

Either of two conditions triggers it. The first is that actual run hours ÷ quantity matches the routing's run standard within 1%. The second is that two or more work orders for the same part and operation agree on run hours per unit within about 1%. The skill's reasoning is that real shop time is not that tidy, whereas an ERP posting the standard is.